Priya, a data engineer at a logistics company, added three folders to her personal Claude Code settings so that sandboxed commands could read them. She suspects the additions do nothing and wants to know why.

Running `/status` or `claude doctor` in Claude Code shows the reason as a warning:

```text
sandbox.filesystem.allowRead is ignored — managed settings set allowManagedReadPathsOnly, so only allowRead paths from managed settings are honored. The 3 entries in /home/you/.claude/settings.json will NOT apply (see https://code.claude.com/docs/en/settings#sandbox-settings).
```

The warning means that managed settings set `allowManagedReadPathsOnly`. While that lock is on, Claude Code honors only the `allowRead` paths that come from managed settings. The `allowRead` entries in the file the warning names, here her `~/.claude/settings.json`, don't apply. Priya doesn't have to act on the warning. If she needs the folders and her organization's managed settings set the lock, she asks her administrator to add the paths to those settings.